**Q: I've made an empty bundle in Claude Tag and have my Amplitude keys ready. What do I click, and what goes in the fields?**

On the bundle's page, click **Add** under **What's in it**, select **Connector**, then **Amplitude**. Leave **Paste an API key** selected and click **Continue to Amplitude**. In the connect form, with **Use an API token** selected, fill in:

- **Claude's API key**: the Amplitude project's API key.
- **Claude's secret key**: the secret key generated for this connector.
- **Allowed websites**: preset to `amplitude.com`.

If Amplitude hosts your data in its EU data center (you sign in at `app.eu.amplitude.com`), replace that host with `analytics.eu.amplitude.com`. Click **Connect** to save. The saved credential still works with every HTTP method, so restrict it to `GET` before adding places to the bundle.